**Two teams, two organizations**

A publishing house's editors use Claude through a Claude Enterprise organization. Now the backend team is building a tool that drafts catalog blurbs from manuscripts, and they plan to call Claude from their Google Cloud project. The team's planning ticket reads, "Reuse the editors' organization."

That line needs correcting. When the team sets up Claude Models on Google Cloud (Anthropic managed), the steps create a new Anthropic organization for that Google Cloud project. The new organization stands apart from every Anthropic organization that the company already has, and a Claude Enterprise organization is no exception.

The ticket should therefore include creating the organization: clicking **Activate** on the Claude page in the Google Cloud console, giving a contact email address, filling in the organization's details and accepting Anthropic's terms. Moving from an existing Anthropic organization is a separate procedure from this account setup.